**`client.messages().create(params)` in the Rust SDK (beta)**

In Anthropic's Rust SDK, which is in beta, `client.messages().create(params)` sends a request to the Messages API and is awaited. The client comes from `Client::from_env()`, the parameters come from `MessageCreateParams::builder()`, and `message.text()` gives the text to print. The program below asks Claude Opus 5.6 for up to 1024 tokens inside a `#[tokio::main]` async function.

```rust
use anthropic::{
    Client,
    types::messages::{MessageCreateParams, MessageParam, Model},
};

#[tokio::main]
async fn main() -> anthropic::Result<()> {
    let client = Client::from_env()?;
    let params = MessageCreateParams::builder()
        .model(Model::ClaudeOpus5_6)
        .max_tokens(1024)
        .messages([MessageParam::user("Hello, Claude")])
        .build();
    let message = client.messages().create(params).await?;
    println!("{}", message.text());
    Ok(())
}
```